The Garvan Institute of Medical Research is a biomedical research institute in Australia. Anthropic's customer Q&A "How the Garvan Institute is changing the way it does science with Claude" describes it as one of the country's leading biomedical research institutes and credits it with deep expertise in three fields: genomics, immunology and cancer. The Q&A is an interview with three of its senior scientists: Chief Scientific Officer Professor Sarah Kummerfeld, Professor Joseph Powell and Professor Daniel MacArthur.